A university lab's systems administrator, Wei, knows his organization has dozens of automation identities, yet his internal dashboard shows exactly 20 of them. His first idea is to ask for 500 at once and be done with it.

The number 20 comes from the default page size of the Claude API's List Service Accounts endpoint, `GET /v1/organizations/service_accounts`. The optional `limit` query parameter sets how many results each page holds. It defaults to 20 and allows values from 1 to 100, so 500 is outside the range.

```bash
curl "https://api.anthropic.com/v1/organizations/service_accounts?limit=100" \
    -H 'anthropic-version: 2026-10-21' \
    -H "Authorization: Bearer $ANTHROPIC_API_KEY"
```

If more accounts remain, Wei follows the `next_page` cursor. The token must be an `org:admin`-scoped OAuth access token, because Admin API keys are not accepted.